**Design note: where operator instructions go in a Claude API conversation (TypeScript)**

An application built on the Claude API has two places for operator instructions, the directions that the application itself gives the model. The first is the top-level `system` parameter of `client.messages.create`. It accepts a plain string, such as `system: "You are a helpful coding assistant."`, or an array of text blocks. A block in the array form can carry `cache_control: { type: "ephemeral" }`, which marks it for prompt caching.

Some instructions only become known partway through a conversation: a mode switch, or state that the application injects. Prompt caching is a prefix match, so rewriting the top-level `system` would invalidate what was cached after the change. The alternative is to leave `system` alone and append a message with `role: "system"` to `messages`. The cached prefix survives, and the new instruction still carries operator authority.

```typescript
const response = await client.messages.create({
  model: MODEL_ID, // must support mid-conversation system messages
  max_tokens: 16000,
  system: [
    { type: "text", text: STABLE_SYSTEM, cache_control: { type: "ephemeral" } },
  ],
  messages: [
    ...history,
    { role: "user", content: userMessage },
    { role: "system", content: "Terse mode enabled - keep responses under 40 words." },
  ],
});
```

Here `STABLE_SYSTEM` is the unchanging prompt, `history` holds earlier turns and `userMessage` is the latest user input. The call is the ordinary `client.messages.create`, with no beta header.

One constraint shapes the design: the feature is model-gated. A model without support rejects the request with a 400 and the text `role 'system' is not supported on this model`.